**A coworker insists the instructions behind Claude Fable 5.1 on claude.ai are kept secret. True?**

Your coworker is mistaken. Anthropic publishes a system prompt for Claude Fable 5.1, and anyone can open it at https://platform.claude.com/docs/en/release-notes/system-prompts/claude-fable-5-1. A system prompt is the set of standing instructions a model is given for a conversation.

Keep its scope in mind when you cite it. The published text is the prompt that Claude Fable 5.1 uses on claude.ai and in the Claude apps, and the page is specific to that model version, as the `claude-fable-5-1` at the end of the address shows.